**Q: Can Claude Code tell our LLM gateway what kind of request it's sending, so the gateway can route or schedule it differently?**

It can, using gateway hint headers. These headers classify each request so that the gateway can make routing and scheduling decisions, and the variable `CLAUDE_CODE_GATEWAY_HINT_HEADERS` makes Claude Code send them.

The variable requires Claude Code v2.1.273 or later, so check which version your developers run. Include it in your rollout when your gateway reads the hint headers. It's a conditional addition to the gateway address and credential that every machine needs, and you can deliver it through managed settings or have developers set it.